**`settings.json` in Claude Code: commit it to git**

`settings.json` is the file that holds Claude Code configuration. Claude Code is built to work well out of the box, so customizing it is optional. When you do customize it, the Claude Code team at Anthropic recommends checking `settings.json` into git so that the whole team benefits from the same configuration. Items shared this way can include custom spinner verbs and a reference to an internal plugin marketplace, which is then added automatically for every developer.